**We've ended up with duplicate agents and a duplicate scheduled deployment after two CI runs of `ant apply`. How?**

A lost lockfile produces exactly this. `ant apply` (from the `ant` CLI) knows which Claude API resources it already made only through `claude-lock.json`. If a CI run updates that file but the change never reaches your default branch, the next run has no record of the new resources and creates them again, scheduled deployments included.

The symptom differs when the first run also updated an existing resource: the next run then refuses to apply instead of creating duplicates. Check whether the job's lockfile commit was actually pushed. On GitHub, rules that block direct pushes to the default branch cause this.